A regulatory affairs specialist at a small drug company is reviewing a draft phase 3 protocol and can't tell which participants count toward which result. Some were randomized but dropped out, and others skipped doses.

The clinical-trial-protocol skill in Anthropic's anthropics/healthcare repository addresses this in its Step 4 reference file, `04-protocol-operations.md`. The file tells Claude to write protocol Section 9.3, Populations for Analyses, at about 50 lines, and to define each group clearly. The Intent-to-Treat (ITT), Per-Protocol and Safety populations are always defined. The modified Intent-to-Treat (mITT) and Evaluable populations are added if applicable.

Section 9.3 then assigns the roles. Primary efficacy analyses use ITT, or mITT if specified. Safety analyses use the Safety population, and supportive efficacy analyses use the Per-Protocol population. The skill's output is a preliminary protocol, not an FDA or IRB determination or approval.